**Lab exercise: giving Claude a calendar server after the first question (Python SDK, `claude-opus-5-6`, beta)**

Goal: a user asks about tomorrow's schedule, and the application makes an MCP connector server's tools available in the same Messages API request while `tools` keeps only `get_weather`.

```python
client = anthropic.Anthropic()

response = client.beta.messages.create(
    model="claude-opus-5-6",
    max_tokens=1024,
    betas=["inline-tools-2026-09-15", "mcp-client-2026-09-15"],
    mcp_servers=[
        {
            "type": "url",
            "url": "https://mcp.example.com/calendar",
            "name": "calendar",
            "authorization_token": "YOUR_TOKEN",
        },
    ],
    tools=[
        {
            "name": "get_weather",
            "description": "Get the current weather for a location.",
            "input_schema": {
                "type": "object",
                "properties": {
                    "location": {"type": "string", "description": "City name"},
                },
                "required": ["location"],
            },
        },
    ],
    messages=[
        {"role": "user", "content": "What is on my calendar tomorrow?"},
        {
            "role": "system",
            "content": [
                {
                    "type": "tool_addition",
                    "tool": {
                        "type": "tool_definition",
                        "definition": {
                            "type": "mcp_toolset",
                            "mcp_server_name": "calendar",
                        },
                    },
                },
            ],
        },
    ],
)

for block in response.content:
    match block.type:
        case "mcp_tool_listing":
            print(block.mcp_server_name, [tool.name for tool in block.tools])
        case "text":
            print(block.text)
```

**Task 1: explain the `betas` list.** Two headers are required. `inline-tools-2026-09-15` is fixed. The second can be `mcp-client-2026-09-15` or `mcp-client-2026-11-21`, but never both at once, and you should confirm that your platform accepts the one you pick.

**Task 2: explain the loop.** The reply opens with one `mcp_tool_listing` block per server whose tool list the API fetched. Each carries `mcp_server_name` and `tools`. Because `content[0]` is then a listing and not the answer, the code branches on `type`.

**Task 3: add a second turn.** Put the assistant message into `messages` exactly as it came back, add the next user message, and repeat both beta headers. The API then relies on the list stored in `mcp_tool_listing` and does not query the calendar server for it again.

Note the order in `messages`: the system message that adds the toolset comes after the user turn.